`managed-agents-2026-04-01` together with `agent-memory-2026-07-22` is a rejected pairing on memory store calls in Claude Managed Agents. The request returns a 400 error on the Claude API, on Claude Platform on AWS and on Claude Models on Google Cloud (Anthropic managed). Memory stores, which persist agent memory across sessions, are in beta, and on these three platforms a store call should carry `agent-memory-2026-07-22` with `managed-agents-2026-04-01` left off. Session endpoints, including attaching a store to a session, still use `managed-agents-2026-04-01`.